**Turning on message previews in Python**

*Python SDK, Claude Managed Agents session. How do I get partial text, and where does the send call go?*

Pass `event_deltas=["agent.message"]` when opening the session-level stream, then send the `user.message` inside the `with` block, once the stream is open:

```python
with client.beta.sessions.events.stream(
    session.id, event_deltas=["agent.message"]
) as stream:
    client.beta.sessions.events.send(
        session.id,
        events=[
            {
                "type": "user.message",
                "content": [
                    {"type": "text", "text": "Describe the repo in one sentence."}
                ],
            },
        ],
    )
    for event in stream:
        print(event.type)
```

The opt-in for this beta feature applies to that one connection, not to the session. Order matters because a connection opened after a model request has started gets no deltas for that in-flight event, and missed deltas can't be requested again.